A team building a coding agent on the Claude API could design its own file-editing tool, but Claude would handle a custom tool less dependably than the interface it already expects. Thousands of successful trajectories with specific tool signatures went into optimizing Claude, which yields more reliable calls and more graceful recovery from errors when those signatures are used. For file edits that signature is `text_editor`. Its trained-in counterparts among the Anthropic-schema tools are `bash`, `memory`, `computer` and `browser`.